**Which Claude models accept `low` through `max`?**

The values `low`, `medium`, `high`, `xhigh` and `max` set how many thinking and tool-use tokens a Claude model spends, but they are not available everywhere. As of the Claude Cookbook's August 9, 2026 cost optimization guide, the span from `low` to `max` was accepted by Opus and Sonnet, whereas Haiku 4.5 had no such setting. A comparison that includes Haiku 4.5 therefore runs it without one. These values belong to the Claude API's `effort` parameter, whose range should be checked per model.